Choosing the `"content"` mode for OpenTelemetry traces in the Anthropic TypeScript SDK depends on placing the value at the right depth of the client options. The mode is one level below `tracerProvider`: the provider goes directly in the `openTelemetry` object, while the mode goes in the `traces` object beside it. The key that receives the string is `contentMode`.

```typescript
// provider is an OpenTelemetry TracerProvider
const client = new Anthropic({
  openTelemetry: {
    tracerProvider: provider,
    traces: {
      contentMode: "content",
    },
  },
});
```